A copy editor at a publishing house opens Claude on Monday and finds that new chats no longer start on the model she is used to. The picker shows an unfamiliar entry as the selected option, and she worries she has lost the ability to choose.

Her admin has turned on Auto, the model router in unified Claude, which is in beta for Enterprise plan organizations and picks a model and effort level for each new chat. Once an admin enables it, Auto appears in the model picker for the chosen members and becomes their default. It doesn't lock anyone in: members can still choose any other model they have access to. When she wants a particular model for a manuscript, such as Sonnet 5.5, she opens the picker and selects it. Otherwise she can leave the chat on Auto.